**Our repo is already set up for Claude Code. Do I need to paste our instructions into the thread when Claude Tag works on it?**

No. After Claude Tag clones a granted GitHub repository into a session, it picks up that repository's Claude Code configuration by itself, with no extra prompt from you. The loading happens on the turn that follows the completed clone. These files come in as project context:

- `CLAUDE.md`
- `.claude/CLAUDE.md`
- `.claude/rules/*.md`

Skills stored in `.claude/skills/` load as well, and Claude can use them during that session. Two pieces of the configuration stay out: hooks defined in `.claude/settings.json` don't run, and `.mcp.json` is never loaded. Claude also has to be told which repository to clone, because a session starts with none checked out.